**A new model in an old thread**

Switching models is the whole job of a refusal retry, while a Claude message thread is bound to a single model. The two can't both hold. If a continue request is refused and the SDK's beta client-side fallback middleware resends it, the outgoing call names the fallback model but still points at the same thread. The error that comes from this is `thread_fingerprint_mismatch`. Its remedy sits in your own request code: send the calls with no `thread` field.